**Failing requests in an unpinned Claude Code session on Amazon Bedrock**

Failing requests from Claude Code on Amazon Bedrock have one possible explanation that applies to setups without a pinned model version. Such a setup runs Claude Code's built-in default model, and the failures can continue until one of two things changes: you pin a model version with an `ANTHROPIC_DEFAULT_*_MODEL` variable, or you get a higher limit for the default. The cause in this case is that the account has no quota for the default model.